**`Null = { "s3:if-none-match" = "false" }`**

This IAM condition makes an `s3:PutObject` permission create-only in the Amazon S3 Terraform setup file for Enterprise Frontier Safeguards (EFS). A request has to carry the `If-None-Match` header, and S3 then refuses a write onto a name already in use.

```hcl
Null = { "s3:if-none-match" = "false" }
```

It is attached to transcript writes under `transcripts/*`, to the setup probe under `transcripts/test-setup/*`, and to writes under `review-summaries/*` and `review-notices/*`. Writes to `review-cases/*` do not have it.